**Q: Since the Claude Code setups in anthropics/claude-code-playground come from different people, I'm guessing there's still some common template that each entry has to follow. Correct?**

Correct. According to `claude-code/README.md` in that repository, every entry in the "Claude Code setups" directory follows the repository's `_template/README.md` template and its pre-flight checklist. That covers entries in all five subdirectories of `claude-code/`: `hooks/`, `claude-md/`, `settings/`, `workflows/` and `mods/`. The same README adds that the entries are personal setups shared as-is, not recommendations, so a shared template doesn't make them official guidance. The Anthropic DevRel team maintains the repository, and its top-level README says that it isn't accepting outside contributions yet.